The raw-API effort probe supplies measured evidence on how effort changes affect Claude's prompt cache. It ran on a current top-tier Claude model and compared two kinds of conversation continuation. In the first kind, the top-level effort was switched, and the full prefix was re-billed on 3 of 3 switches. In the second kind, effort stayed the same, and none of 9 continuations re-billed the prefix. The result is consistent with top-level effort shaping the rendered prompt on the Messages API.